**Policy entries for the `anthropic-efs-*` accounts**

The `anthropic-efs-*` accounts belong to Anthropic and must be allowed when domain-restricted sharing, which limits IAM grants to your organization's members, is on for a Google Cloud project used for Enterprise Frontier Safeguards (EFS, beta) customer-owned storage. The project's Cloud Storage service agent must be allowed too. Written for a policy, Anthropic's seven entries are:

```
serviceAccount:anthropic-efs-ingest@anthropic-storage-us.iam.gserviceaccount.com
serviceAccount:anthropic-efs-read@anthropic-storage-us.iam.gserviceaccount.com
serviceAccount:anthropic-efs-maintenance@anthropic-storage-us.iam.gserviceaccount.com
serviceAccount:anthropic-efs-media-erasure@anthropic-storage-us.iam.gserviceaccount.com
serviceAccount:anthropic-efs-verify@anthropic-storage-us.iam.gserviceaccount.com
serviceAccount:anthropic-efs-transcripts@anthropic-storage-us.iam.gserviceaccount.com
serviceAccount:anthropic-efs-review@anthropic-storage-us.iam.gserviceaccount.com
```